**I found old Compliance API entries for members on domains we never verified, with `user_agent` set to `UNKNOWN`. Shouldn't those not exist?**

They're legitimate leftovers. Until about 17:00 UTC on November 13, 2026, the Activity Feed could record account-level activities (those with a `null` `organization_id`) for members on unverified domains too, and those records were kept in the feed. For a member on a domain you haven't verified, some details come back as placeholders: `ip_address` reads `0.0.0.0`, `user_agent` reads `UNKNOWN`, and in `claude_user_settings_updated` every `previous_value` and `current_value` is `null`. Verifying that domain restores most of these details, though not necessarily all. If your parent organization requires SSO, verification also makes SSO mandatory on that domain for the same products.